Tomás maintains an adoption dashboard for a software consultancy. His plugin chart reserves a bar for each of five Claude products, and the bars for plain chat and Office never fill. He has opened a ticket assuming that his import job drops rows.

Nothing is being dropped. On the `/plugins` endpoint of Claude's organization analytics API, the `product` value, which names the product that produced a row's activity, is only ever `cowork`, `claude_code` or `chat_cowork_unified` (Chat and Cowork unified, which is Cowork's features inside claude.ai chat). Those are the only surfaces with plugin attribution, so `chat` and `office_agent` do not occur there.

Tomás should build the plugin chart around those three values. The full five-value list applies to Get Connector Usage (`GET /v1/organizations/analytics/connectors`), which is available on a Claude Enterprise plan with a `read:analytics` API key.